A contractor asks for an assessment of a warehouse application named `inventory`, and the run stops at once with word that the code is not there. The repository sits elsewhere on her disk. The `modernize-assess` command of the code-modernization plugin for Claude Code expects the code at `legacy/$system`, where `$system` is the name given as the first argument. That path is often a symlink to where the code really lives, so the command tells Claude to say in one line where it points before starting:

```
readlink legacy/inventory
```

If `legacy/$system` does not exist, the command has Claude stop and say so, since nothing can run without the code. The fix is to run the plugin's `modernize` command with the real location:

```
/code-modernization:modernize inventory --source <path to the code>
```